The manager-report skill in the Common Room plugin tells Claude how to present a report. Claude leads with one sentence a manager can act on, such as "Two of your eight reps sent nothing to sequences last week.", and then shows the table. It states the window, time zone and teams covered, and says what a metric counts when that matters. For trends it offers a chart, as a chart or doc artifact if the client supports one. Activity isn't an outcome, so questions about pipeline or meetings go to the roi-attribution skill.